**Decision guide: Standard or Premium seat on the Claude Team plan**

The Claude Team plan sells two kinds of seat, and the choice between them turns on how much usage a person needs. A Premium seat contains all the features of a Standard seat and adds significantly more usage.

**Features are covered by either seat.** A Standard seat already brings everything in the Pro plan: all available models, Claude Code for delegating coding tasks from the terminal, Cowork, projects, knowledge bases and collaboration features, a 200k context window, priority access during high-traffic periods, and early access to new features. Nobody needs Premium just to get Claude Code or Cowork.

**Capacity differs.** Measured against the Pro plan's per-session usage allowance, Standard provides 1.25x and Premium provides 6.25x, five times the Standard figure. Premium is still limited: each seat type also has a weekly usage limit that applies across all models.

**Price differs.** For US customers, before applicable taxes, Standard is $25 per member per month on monthly billing and $20 on annual billing. Premium is $125 on monthly billing and $100 on annual billing. Regions vary in pricing, currency and tax handling, prices and plans can change at Anthropic's discretion, and claude.ai/upgrade lists current local pricing.

**How to choose**

- Pick Standard for a member whose work fits within somewhat more per-session usage than Pro offers.
- Pick Premium for a power user who needs extended capacity for demanding workloads.
- Decide person by person. An organization can assign Premium seats to its heavy users and leave everyone else on Standard.